Maryland Community Compass is the State of Maryland's neighborhood development data platform, and it is free to use. It brings data insights, funding resources, and support together in one place, with the stated aim of fostering thriving businesses and communities statewide. The platform has a listing in the Claude marketplace, where it is described as "Maryland's neighborhood development data platform" and where an "Add to Claude" option is offered.